**A Bedrock guardrail filter that needs marked-up prompts**

Leila is a cloud engineer whose Claude apps gateway sends requests to Amazon Bedrock as its upstream. She turned on the prompt attacks filter of an Amazon Bedrock guardrail and learned that the filter needs prompts wrapped in input tags. She started sketching a small proxy to add those tags herself.

The gateway can do it. Claude Code 2.1.316 (October 31, 2026) added `guardrail.input_tagging` on Claude apps gateway Bedrock upstreams. The setting wraps prompts in the input tags that the guardrail's prompt attacks filter needs. The value `all_messages_and_system` also tags the system prompt.

Leila drops the proxy idea and sets `guardrail.input_tagging` on her Bedrock upstream. She wants the system prompt tagged along with the messages, so she chooses `all_messages_and_system`. The setting was added for the gateway's Bedrock upstreams specifically.